**Which PHP SDK release added which model**

Typed computer and browser toolset tool calls reached PHP developers on 2026-10-07, when version 0.56.0 of `anthropics/anthropic-sdk-php` shipped; the model name that arrived with them was `claude-haiku-5-5`. About a month later, on 2026-11-09, release 1.7.0 of the same Anthropic SDK brought a pair of model names: `claude-mythos-5-2` and `claude-fable-5-2`.